A bookkeeper uploads two ad exports for a client and notices that the column labels don't match.

Header names differ by platform and export settings, so the ad-manager skill in Anthropic's Small Business plugin tells Claude to map them, not assume. Common names are:

- Spend: `Amount spent (USD)`, `Cost`, `Total spent`
- Impressions: `Impressions`, `Impr.`
- Clicks: `Clicks (all)`, `Link clicks`, `Clicks`
- Results: `Results`, `Conversions`, `Leads`, `Purchases`
- Cost per result: `Cost per result`, `Cost / conv.`, or computed

A column labeled `Cost` in one file and `Total spent` in the other both map to spend. If she searches for a date column and finds none, that is expected: the date range usually sits in a header row above the table.